Before taking an action in a linked service, Claude can pause and ask the user to approve it. These actions are the tools of a connector, Claude's link to an outside app. A user who no longer wants to be asked about a particular tool selects **Always allow**, which removes the prompt for that tool going forward. To simply let the current call proceed, the user selects **Allow once**. The decision isn't permanent, since the connector's tool permissions can be edited afterward.